**We already did a PIA on this tool. That covers the AI impact assessment too, doesn't it?**

Not according to the `aia-generation` skill in the ai-governance-legal plugin of Anthropic's claude-for-legal repository, which treats the two as different exercises. A PIA asks whether personal data is handled lawfully. An AI impact assessment, or AIA, asks whether the AI system is designed and deployed responsibly. The skill says of the two: "They often need to happen in parallel; they're not substitutes." Its output includes a handoff flag for a privacy PIA, alongside the AIA document and its conditions list.